**Q: I copied the join code from the Zoom Video SDK Windows samples, and it connects audio while joining. Should I change that?**

You should. The production quality review in the Zoom plugin's UI Integration Guide for the Zoom Video SDK on Windows found an audio connection timing issue affecting the Win32 sample and the C++/CLI Wrapper (the bridge that the C# samples use to reach the native SDK). Both set:

```cpp
sessionContext.audioOption.connect = true;
```

The fix, which the review describes as recommended per the Zoom docs, has two parts. Turn the option off for the join:

```cpp
sessionContext.audioOption.connect = false;
```

Then call `startAudio()` inside the `onSessionJoin` callback. The review's reason is that connecting during join may bring audio up before the session is fully established.